**Q: I'm designing a "reasoning" panel that sits beside each Claude reply. Will there always be something to put in it?**

Not always, so design an empty state. With adaptive thinking on the Claude API, Claude determines for each request whether to think before answering. A single conversation can therefore contain some turns with thinking and some turns without it, and your panel should handle both.

How often thinking appears depends on the model and on effort, the setting for how many tokens Claude spends on a response. Claude Fable 5.2 (`claude-fable-5-2`) thinks before almost every reply at `high` effort and higher. "Almost every" still leaves exceptions, so keep the empty state for that model too.